Marta leads a small team building a webinar booking site, and she wants a short checklist that her two developers can follow so forged sign-in callbacks are refused.

The Zoom plugin for Claude, a partner-built plugin in anthropics/knowledge-work-plugins, gives such a sequence on its OAuth state-parameter page. The `state` parameter is a random value that protects against Cross-Site Request Forgery (CSRF), and the protection has five steps:

1. The app generates a random state before redirecting to OAuth.
2. The app stores the state in the user's session.
3. Zoom includes the state in the callback.
4. The app verifies that the returned state matches the session value.
5. If it doesn't match, the app rejects the request as CSRF.

Only the third step belongs to Zoom, so Marta's developers write the other four.